**Q: We may move the Claude for Manufacturing morning report from a manual request to cron later. My understanding is that the output should be the same either way. True?**

A: Yes, that is the design. The plugin's scheduling document names three triggers (Claude Code's own scheduling, an operating-system scheduler such as cron, systemd timers or Task Scheduler, and a person) and says the plugin's job is to make all three produce the same output. It credits two properties for this. One is idempotence: a re-run for the same production day rewrites that day's report instead of adding another. The other is the no-questions rule: the unattended run asks nobody anything.